**Certificate verification can't be disabled with `sslVerify` for the marketplace clone**

An administrator facing a certificate error on a git plugin marketplace in Claude Desktop on 3P might try to turn verification off in git's configuration. That approach fails, because the clone keeps verifying certificates even with `http.sslVerify` set to `false`, either for all addresses or for the marketplace's address alone. The reason for a failed load appears in the banner on the **Plugins** page.